Kwame, a sales analyst, saved the recipe for last week's report as agent instructions: join `orders` to `customers` on `customer_id`, filter where `region = 'EMEA'`, and sum `amount`. His manager then asked about a different region and table, and the recipe was useless.

An Agent Skill should favor procedures over declarations. It teaches the agent how to approach a whole class of problems, not what to produce for one instance. Kwame rewrites his `SKILL.md` instruction file as a method that works for any analytical query:

```markdown
1. Read the schema from `references/schema.yaml` to find relevant tables
2. Join tables using the `_id` foreign key convention
3. Apply any filters from the user's request as WHERE clauses
4. Aggregate numeric columns as needed and format as a markdown table
```